An operations engineer at an online-course company plans to reuse her scripts for administering an Anthropic organization. Meanwhile a developer on her team, who can call Claude without trouble, reports that he can't get into the web dashboard to find the workspace ID.

The company runs on Claude Models on Google Cloud (Anthropic managed), the Anthropic-operated Claude API reached through a Google Cloud project. Most of the Admin API is not offered on this platform, so each call in her scripts needs checking before reuse.

The dashboard is the Claude Console, which is reached from the Google Cloud console. Of the predefined roles (`roles/claude.admin`, `roles/claude.user` and `roles/claude.viewer`), only `roles/claude.admin` can open it. The developer holds `roles/claude.user`, so he asks someone with Console access for the `wrkspc_` ID under Settings > Workspaces. For tasks possible either way, the team uses the API or the `ant` CLI.